Amara handles growth for an online language school that advertises in several countries. Sign-ups dipped this week, and she has a list of questions. Which age groups are responding? Is one country or one ad position costing more than the rest? Did any ads get turned down? Is the Meta Pixel working?

The Claude marketplace plugin Meta Ads by OG: Facebook & Instagram Ads covers these questions once her Meta ad account is connected. Its listing says that it provides live performance reports by age, country and placement. The listing adds that users can see where ads cost more or were rejected, and can check their Meta Pixel. Amara could therefore pull the breakdowns, look for costly or rejected ads, and check the pixel, all from Claude.